Ingrid leads a small mobile team. She has the Google Cloud sign-in working in GitLab and needs the part of the job that starts Claude on a task, with a sensible instruction when nobody supplies one.

The example job for Google Cloud's Agent Platform in Claude Code for GitLab CI/CD (beta, maintained by GitLab) is triggered by the `web` pipeline source and runs two commands:

```yaml
rules:
  - if: '$CI_PIPELINE_SOURCE == "web"'
script:
  - /bin/gitlab-mcp-server || true
  - >
    CLOUD_ML_REGION="${CLOUD_ML_REGION:-us-east5}"
    claude
    -p "Task: ${AI_FLOW_INPUT:-'Review and update code as requested'}"
    --permission-mode acceptEdits
    --allowedTools "Bash Read Edit Write mcp__gitlab"
    --debug
```

`-p` passes the instruction inline, taking `AI_FLOW_INPUT` or falling back to the review prompt. The region falls back to `us-east5`. `--allowedTools` includes `mcp__gitlab`, which should be enabled for the job to write comments or open merge requests. Flags can vary by version, so Ingrid can check `claude --help` in the job.